Tomás is writing an application that connects to Model Context Protocol (MCP) servers, the programs that give language models secure access to tools and data. To check his work, he has been hacking together a throwaway server, but it only offers one tool, and he keeps wondering what he has missed.

The Everything server, one of the current official MCP reference servers, is meant for this job. It is a reference and test server, and it includes three kinds of MCP offerings in one place: prompts, resources and tools. Pointing his application at Everything lets Tomás try all three without building his own test fixture. Its code is in the `modelcontextprotocol/servers` repository on GitHub, at https://github.com/modelcontextprotocol/servers/tree/main/src/everything, where he can also read how each part is implemented.